Creation, Deployment and Transparency Diligence are the three kinds of Diligence to plan for when automating a business process, according to Claude Academy's course AI Fluency for Small Businesses. Diligence itself is one of the four dimensions of the 4D Framework; the other three are Delegation, Description and Discernment. Being able to plan for all three kinds is a stated learning objective of the course's lesson "Tying it all together".